# Design note: automating a migration with Claude Code

**Background.** Our team is moving a service to a new framework over several weeks. We track the work in Linear and discuss it in Slack. This note records which Claude Code feature handles each part.

**The migration itself goes in a project.** Projects in Claude Code are meant for ongoing work, with Claude coordinating it over parallel cloud sessions. That matches an effort that continues for weeks and splits into pieces.

**The nightly status check is a cloud scheduled task.** This kind of task, formerly called a routine, is a saved prompt, repository list, and connector set that runs automatically in the cloud. We will create it from the migration project, so that it shows up under the project's **Scheduled tasks** view next to the work it reports on.

**Linear and Slack come in through MCP connectors.** Connectors are how Claude Code reaches external services such as these two, or Google Drive. Both will be saved in the nightly task's connector set.

**Pull request checks use GitHub Actions.** Claude Code's GitHub Actions integration runs Claude inside the CI pipeline when repository events occur, and we want this check to be part of CI.

**Alternative considered.** A cloud scheduled task accepts a GitHub trigger that responds to pull requests or releases, and one task can combine it with a schedule. We declined because that run would execute on cloud infrastructure for scheduled tasks instead of in our pipeline.

**Risks.** Cloud scheduled tasks in Claude Code are in research preview, so behavior, limits, and API surface may change. They need a Pro, Max, Ultra, Team, or Enterprise plan. We are on Team, where an Owner can switch off **Scheduled tasks** under **Organization settings > Capabilities > Remote sessions**, which would stop the nightly check.